Unified quality assurance and automated security checks are the benefits that Anthropic's case study ties to a monthly volume of millions of pull requests, the proposed code changes that developers submit for review. The platform processing that volume is CodeRabbit, which uses Claude for its AI-powered code review. The case study expresses the scale only as "millions of pull requests monthly."